A game studio on Claude Enterprise wants a small wallboard that shows recent organization events. The developer, unsure which permissions he will need, asks the owner to tick every box when creating the credential.

Two of those boxes grant far more than a wallboard uses. On a Compliance Access Key, the claude.ai key type for the Compliance API, each permission is a scope:

- `read:compliance_user_data` can read every chat, file, project and session transcript in every organization the key covers. That includes content the primary owner has not seen.
- `delete:compliance_user_data` can permanently delete chats, files, projects and code artifacts.

The wallboard only reads the Activity Feed, which `read:compliance_activities` grants. A key's access is set at creation, so the owner selects that single scope and leaves the user-data read and delete scopes unticked.